"Confirm Integration Surface" is the first check in the Video SDK macOS runbook of the partner-built Zoom plugin for Claude. It asks the developer to confirm that the app is a Video SDK custom session flow for macOS and not a Meeting SDK app. It then asks that the UI and state be driven by session events rather than meeting semantics. Where a wrapper platform is involved, the check adds a requirement for JS/native bridge synchronization checks, covering the link between JavaScript and native code.